The copy of Legacy zero data retention (Legacy ZDR) to a new internal organization, used for a company's staff access to Claude, can be interrupted. Setting up Enterprise Frontier Safeguards (EFS, in beta) in that organization stops it. So does setting up a customer-managed key there, or turning off Anthropic Human Review. Leave all three alone until Legacy ZDR is on.